An auction-house cataloguing tool on `claude-opus-5-6` handles long appraisal sessions in two modes. In quiet periods it summarizes everything except the last few lots discussed. During a live sale it summarizes while the cataloguer keeps typing. The developer wants to know which messages the rules about thinking cover.

Both modes produce kept turns, the Claude API's name for turns that follow a compaction block (the summary returned by compaction, a beta feature with the header `compact-2026-09-04`). In compaction that keeps recent turns, they are the recent turns left out of the compaction request, here the last few lots. In compaction in the background, they are the turns that arrived while the API was writing the summary, here the cataloguer's typing during the sale. If the tool sends thinking blocks back to a model with preserved thinking, the conditions for valid thinking apply to the kept turns in either mode.